**A 401 error during customer-owned storage setup**

If an Admin API call returns 401 while you register, check or attach a bucket for Enterprise Frontier Safeguards customer-owned storage, get a fresh access token, since these tokens last only a short time. Two conditions apply to the replacement, just as they did to the original: its owner must be an account with the admin role, and it must carry the `org:admin` scope. Enterprise Frontier Safeguards is in beta.